**Participant files and facilitator files in Agent Battle: a comparison**

Two roles share the `agent-battle/` directory of Anthropic's `anthropics/cwc-workshops` repository. Participants compete in Agent Battle, a Claude Managed Agents workshop in which a cloud-run agent drives a local Minecraft bot to collect diamonds. Facilitators host the session. Each role has its own files.

| | Participant | Facilitator |
|---|---|---|
| Shell script | `setup.sh`, the launcher | `host.sh`, for a self-hosted event server |
| Main file to open | `my_agent.py` | `HOST.md`, the runbook |
| Relationship to `event/` | Doesn't run it | Deploys it |

A participant's configuration goes in the `AGENT = dict(...)` block of `my_agent.py`, which the workshop README calls "your whole interface". Getting to the point of running it is the work of `setup.sh`, which covers dependencies, the Minecraft server, the bot and the relay.

A facilitator starts from `HOST.md`. The companion script `host.sh` self-hosts the event server, and it is the fallback path.

Both roles depend on `event/`, the shared event server that combines a leaderboard, a wiki MCP, a bot relay and an admin panel. Participants' bots connect outbound to it, and their runs post to its leaderboard. One case softens the split between the roles: in solo mode, `setup.sh` starts a local event server.

Some rules are out of the participant's hands. The 5-minute cap and the start position are fixed by the bot and enforced by the leaderboard, not by anything in `my_agent.py`.